**Replacing the signing secret without signing anyone out**

Three deployment rolls let a Claude apps gateway switch its JWT signing secret while current sessions survive. The first roll lists both secrets, old ahead of new. Once all replicas have restarted, the second swaps the order, which makes the new secret sign fresh tokens while earlier tokens continue to verify. The third drops the old secret, and it comes only after all replicas have restarted again and the session lifetime, `ttl_hours`, has passed with some margin. Each change is an edit to the array in `session.jwt_secret`.